**Q: I keep seeing "Feature Factory" mentioned alongside Twilio and Claude Code. What does the thing actually do with an idea once you hand it one?**

The Feature Factory is a self-learning development system that Michael Carpenter, Director of Product on Twilio's Programmable Voice team, built with Claude Code. You give it a brainstormed idea, and it runs that idea through a pipeline of specialized subagents, each responsible for one stage of the work. Carpenter listed them in Anthropic's customer Q&A: architect, spec, test generation, development, review and documentation.

What comes out of the pipeline is specs, tests, working code and documentation. Carpenter called the pipeline the simplest description of the system and said the real leverage is that it learns as it goes.